**Turning off `--plugin-dir`, `--plugin-url` and `CLAUDE_CODE_PLUGIN_DIRS`**

The `--plugin-dir` flag, the `--plugin-url` flag and the `CLAUDE_CODE_PLUGIN_DIRS` variable in Claude Code can all be turned off by an administrator. The control lives in managed settings, where an organization's plugin rules are enforced. It is listed as its own control, beside allowlisting or blocklisting marketplace sources, force-enabling plugins, limiting hooks and blocking plugins from members' claude.ai accounts in terminal sessions.